**I assumed Anthropic's internal-comms skill only kicks in for company newsletters. Is that right?**

No, its scope is wider. The description of the internal-comms skill, in Anthropic's GitHub repository anthropics/skills, says Claude should use the skill "whenever asked to write some sort of internal communications." A skill here is a folder of instructions and resources that Claude loads for a specialized task. Company newsletters are one of the seven kinds of writing that this skill lists. The other six are 3P updates (Progress, Plans, Problems), FAQ responses, status reports, leadership updates, project updates and incident reports. The description ends its own list with "etc.", so the named types are examples. A request for an incident report falls under the skill just as a newsletter request does.